**Code review checklist: Zoom Virtual Agent in an Android WebView, steps three to seven**

This checklist follows the virtual-agent skill of the Zoom plugin, a Claude plugin for Zoom integrations found under `partner-built/zoom-plugin` in Anthropic's knowledge-work-plugins repository on GitHub. The skill lays out an Android WebView lifecycle for Zoom Virtual Agent in seven steps. A WebView is the Android view that shows web pages within an app. Building the intent and configuring the WebView are steps one and two. The remaining five are injecting the user context config, injecting the bridge script, handling callbacks, routing URL actions and handoff payloads, and closing the view while cleaning references. Each question below tests one of those five.

- **Is the user context config injected before page interaction?** The skill places this injection at step three and states that timing as its condition.
- **Does the bridge script go in on `zoomCampaignSdk:ready`?** Step four ties the injection to that event by name.
- **Are callbacks handled via `@JavascriptInterface`?** This annotation is the mechanism that step five names for callbacks.
- **Does the app route both URL actions and handoff payloads?** Step six follows callback handling and covers the two together, so code that routes only one of them matches half of the step.
- **What happens on exit?** The seventh and last step has two parts. The app closes the view, and it cleans references.

A reviewer can also check the order, since the skill numbers the steps and lists the config injection ahead of the bridge script injection.